**Code review: a Python script that reads Claude for Government tenant analytics exports**

The script reads a **By organization** CSV file, downloaded from the beta **Analytics** page of the Claude for Government tenant admin portal. The submitted version:

```python
import csv

with open(path, encoding="utf-8") as f:
    rows = list(csv.DictReader(f))

spend = sum(float(r["estimated_spend_usd_before_discounts"]) for r in rows)
```

**Encoding.** These files are UTF-8 with a byte order mark, and the script must expect one. In Python, that means `utf-8-sig`.

**Empty amounts.** `float("")` raises an error. The `spend_covers` column says which requests the estimate covers, and when its value is `none_all_anthropic_managed`, every request ran on Anthropic-managed tiers and the amount is empty. The other values are `all_requests`, `self_managed_only` (requests on self-managed tiers, excluding those counted in `anthropic_managed_tier_requests`), and `no_usage` (a line without requests).

```python
import csv

with open(path, encoding="utf-8-sig") as f:
    rows = list(csv.DictReader(f))

spend = sum(
    float(r["estimated_spend_usd_before_discounts"])
    for r in rows
    if r["spend_covers"] in ("all_requests", "self_managed_only")
)
```

**Reuse on other files.** The revised code won't work on a **This table** export. That file is the only one without `spend_covers`, and it carries the same estimate as `estimated_spend_usd`, with 0 for usage on Anthropic-managed tiers.

**Planned headcount.** The author proposed summing user columns in the same loop. Please don't. In **By organization** and **By billing account**, someone who moved between organizations can show up in several lines, so a sum of any column that begins with `active_users` can count that person twice. Read `active_users_counted_once` from the **Totals** file.